`That address looks like it has a secret` is the message with which `claude mcp add --web` stops when the URL you gave appears to contain a secret. This Claude Code command adds a remote Model Context Protocol (MCP) server to your claude.ai account as a connector, given a name and an `https://` address. To get past the message, take the secret out of the address and run the command again, or go to claude.ai/customize/connectors as the message directs.